# Decision guide: daily, per-user or per-project analytics in the Anthropic Go SDK

These choices apply to the beta organization analytics methods in `anthropic-sdk-go`, all reached through `client.Beta.Organization.Analytics`. Each method is named `List`, takes a `context.Context` and a params value, and returns one paginated result plus an `error`.

**Do you want single-day activity summaries?** Choose `Summaries.List` with `anthropic.BetaOrganizationAnalyticsSummaryListParams`. The request is GET /v1/organizations/analytics/summaries, and the result is `*pagination.PageCursor[anthropic.BetaAnalyticsSingleDayActivitySummary]`.

**Is the question about users?** Two methods have similar names.

- For user activity, call `Users.List` with `anthropic.BetaOrganizationAnalyticsUserListParams`. It reaches GET /v1/organizations/analytics/users and yields `*pagination.PageCursor[anthropic.BetaAnalyticsUserActivity]`.
- For the user usage report, call `UserUsageReport.List` with `anthropic.BetaOrganizationAnalyticsUserUsageReportListParams`. It reaches GET /v1/organizations/analytics/user_usage_report and yields `*pagination.ReportPageCursor[anthropic.BetaAnalyticsUsageUsersItem]`. The page wrapper here is `ReportPageCursor`, a different type from the `PageCursor` that `Users.List` returns.

**Is the question about projects?** The SDK keeps two project methods apart, each with its own path, params type and item type.

| | `Apps.Chat.Projects.List` | `Projects.List` |
|---|---|---|
| GET path | /v1/organizations/analytics/apps/chat/projects | /v1/organizations/analytics/projects |
| Params | `anthropic.BetaOrganizationAnalyticsAppChatProjectListParams` | `anthropic.BetaOrganizationAnalyticsProjectListParams` |
| Item | `anthropic.BetaAnalyticsProjectActivity` | `anthropic.BetaAnalyticsSessionProjectActivity` |

The names cross over in a way that invites mistakes. The shorter item name, `BetaAnalyticsProjectActivity`, belongs to the longer path under `apps/chat`. The shorter path, /v1/organizations/analytics/projects, returns the item type with `Session` in its name. Pick the method first, then copy its params type and item type together.